**When Inscribe compared AI options, what made it settle on Claude?**

Speed, accuracy, and privacy measures decided it, according to Anthropic's case study on Inscribe, a company that builds AI Risk Agents to automate fraud and risk work for banks and fintechs. The choice came after an evaluation of AI technologies. Conor Burke, Inscribe's CTO and co-founder, said: "Claude stood out for its performance, low latency, and ability to scale costs according to task complexity." He singled out data handling as well: "Crucially, Claude's approach to data privacy aligned with our need to protect sensitive financial information."